**My catch block only handles `Anthropic.APIError`, and I assumed every failure in the Claude TypeScript tool runner was one. Why do some slip past?**

Two failures of a streaming beta tool runner (`client.beta.messages.toolRunner` with `stream: true`) aren't `Anthropic.APIError` instances: tool-input JSON that the SDK can't parse, and a connection that drops mid-stream. These are the cases to re-issue. Put the loop inside try/catch, rethrow real API errors, and retry the turn for the others with a cap on consecutive failures:

```typescript
} catch (err) {
  if (err instanceof Anthropic.APIError || attempt >= 2) throw err;
  runner = client.beta.messages.toolRunner({ ...runner.params });
}
```

`attempt` is your retry counter. With unparseable JSON the `tool_use` block never completed, so no `tool_use_id` exists to answer with an `is_error` result.